**I thought the built-in agent toolset in Claude Managed Agents was all-or-nothing, so dropping web access means dropping the whole thing. True?**

No. Web fetch and web search each have their own config, and you switch them off one at a time through the toolset's `configs:` array. All three classes come from `Anthropic\Beta\Agents` in the PHP SDK (1.0.0+):

```php
use Anthropic\Beta\Agents\BetaManagedAgentsAgentToolset20260401Params;
use Anthropic\Beta\Agents\BetaManagedAgentsWebFetchToolConfigParams;
use Anthropic\Beta\Agents\BetaManagedAgentsWebSearchToolConfigParams;

$toolset = BetaManagedAgentsAgentToolset20260401Params::with(
    configs: [
        BetaManagedAgentsWebFetchToolConfigParams::with(enabled: false),
        BetaManagedAgentsWebSearchToolConfigParams::with(enabled: false),
    ],
);
```

Put `$toolset` in the `tools:` array of `$client->beta->agents->create()`. Set `enabled` to true on either tool only when the job as described needs the web; a general-purpose or open-ended job keeps both off.